To send a command from a host page into the embedded Zoom phone, the page first needs a reference to the iframe and then a target origin for the message. The reference comes from `document.querySelector('#zoom-embeddable-phone-iframe')`. Commands then go out in the form `iframe?.contentWindow?.postMessage(message, ZOOM_ORIGIN)`, where `message` is the command object and `ZOOM_ORIGIN` holds `'https://applications.zoom.us'`. This is how the Smart Embed bridge example in the phone skill of the partner-built Zoom plugin (anthropics/knowledge-work-plugins) addresses Zoom Phone Smart Embed.

```javascript
const iframe = document.querySelector('#zoom-embeddable-phone-iframe');
const ZOOM_ORIGIN = 'https://applications.zoom.us';
```